Three weeks after launch, the handler that a chatbot-builder platform wrote for "Anthropic restricted one of our user profiles" has never fired. Registration succeeded and the URL is reachable, so the developer suspects a bug.

Nothing is broken. Organization webhooks (beta, Claude API) accept these two types in an endpoint's `enabled_events`:

```json
[
  "user_profile.enforcement_action_opened",
  "user_profile.enforcement_action_resolved"
]
```

Delivery of these user profile events isn't live, however, and Anthropic doesn't send them. An endpoint can be registered and a handler built ahead of time, but silence at that URL says nothing about whether a profile has been restricted or banned.

To learn the real state, the platform should list its user profiles by enforcement status, at a regular interval such as once a day. A profile that appears in none of those lists has no open enforcement action.